**The `"error"` value for mismatched thinking**

`"error"` is the strict value of `thinking.block_binding.prefix_mismatch_behavior`, a Claude API beta setting that comes with the header `thinking-binding-controls-2026-08-01`. When a thinking block in the request fails the prefix check, for instance because `system` changed after Claude produced it, the API rejects the request. The 400 error names the first invalid block. It applies on models with preserved thinking, including Claude Haiku 5.5, which might otherwise return no error.

```json
{
  "thinking": {
    "type": "adaptive",
    "block_binding": {"prefix_mismatch_behavior": "error"}
  }
}
```